Several Messages API requests can be submitted together as one Message Batch from Python. Each request keeps its usual parameters, nested under `params`, and is labeled with an identifier in `custom_id`. The Anthropic Python SDK accepts the whole array through `client.messages.batches.create(requests=[...])`, called here on an `Anthropic` client:

```python
client.messages.batches.create(
    requests=[
        {
            "custom_id": "my-first-request",
            "params": {
                "model": "claude-opus-5-6",
                "max_tokens": 1024,
                "messages": [{"role": "user", "content": "Hello, world"}],
            },
        },
        {
            "custom_id": "my-second-request",
            "params": {
                "model": "claude-opus-5-6",
                "max_tokens": 1024,
                "messages": [{"role": "user", "content": "Hi again, friend"}],
            },
        },
    ]
)
```